A Claude Code user who would rather have Claude judge automatically when a task calls for a dynamic workflow (parallel subagents run by a script Claude writes) can hand over that choice with one setting. It is found in the effort menu, is specific to Claude Code, and also puts the effort level at `xhigh`. Its name is `ultracode`.